The Zoom plugin's webhook server example, in Anthropic's knowledge-work-plugins repository, sets a timing rule for a Zoom webhook endpoint: it should always respond with HTTP 200 within 3 seconds. In the basic Express.js server, the rule appears as a comment on the final line of the `/webhook` handler, after the event has been handled:

```javascript
// Always respond with 200 within 3 seconds
res.status(200).send();
```